**Settings errors for permission rules in Claude Code 2.1.260**

An invalid-settings report for a rule that used to pass without comment could appear after an upgrade to Claude Code 2.1.260, released September 3, 2026. One cause was trailing text after the closing parenthesis, as in `Bash(ls) x`; such a rule had never matched and had previously been ignored in silence. A different settings error covered paths where a backslash before `(` escapes the parenthesis instead of separating path parts. That error began proposing an unambiguous spelling for rules such as `Edit(C:\dir\(name)\**)`.